A Skill that needs an API key, token or password should get it from an environment variable or a secure credential store. Placing the secret directly in a file or script leaves it visible in two places, Git history and the context window. Enterprise reviewers check every Agent Skill for such embedded values before deployment, under the risk indicator called hardcoded credentials, which has a High concern level.